**Cheat sheet: auto-resume names per SDK?**

*Documenting Resumable Messages for a polyglot codebase. What does each Anthropic SDK call its helper?*

Automatic resuming for this beta feature is set up at client creation, with a limit on the resuming requests of each turn. It applies to requests through the beta messages interface:

| SDK | Helper | Interface |
|---|---|---|
| Python | `BetaAutoResumeMiddleware` | `client.beta.messages` |
| TypeScript | `betaAutoResumeMiddleware()` | `client.beta.messages` |
| C# | `BetaAutoResumeHandler` | `client.Beta.Messages` |
| Go | `betaresumption.WithResumes()` | `client.Beta.Messages` |
| Java | `BetaAutoResumeInterceptor` | `client.beta().messages()` |
| Rust | `beta_max_resumes()` | `client.beta().messages()` |

In PHP, the interface that automatic resuming covers is `$client->beta->messages`. Whichever language you use, the Claude API bills every resuming request.